Tomasz owns a small moving company and budgets by the month, like his truck lease and insurance. An ad dashboard showing a daily figure and "+25%" tells him little about what will leave his bank account.

The ad-manager skill in Anthropic's small-business plugin has a Change Playbook with two rules for this. Approval blocks, the summaries Claude shows before any ad change, always use absolute dollars; a percentage may appear beside the dollars, never instead of them. Amounts are also converted to monthly figures, because ad platforms speak in daily budgets while owners think in monthly bills. Both are shown when they differ meaningfully.

The playbook's own budget example opens with the daily change and then gives monthly totals:

```
Change:      Increase daily budget on "Spring Tune-Up" from USD 60 to USD 75
Costs today: USD 1,840 a month
After:       USD 2,300 a month
```